After trouble with changing links, the developer of a used-car appraisal tool on Claude Fable 5.1 writes a migration: convert every vehicle photo in ongoing chats from a `url` source to base64. It seems safer, yet it damages those chats.

Preserved thinking on the Claude API checks that the conversation before each replayed thinking block is unchanged. Switching an earlier image or document block away from a `url` source is itself an edit to that conversation, so the migration breaks the reasoning that came after those photos.

The choice of source has to be made up front. For photos and inspection documents that Claude will refer to over several turns, send a `file_id` or base64 data in the very first request that includes them. Apply the new approach to new conversations rather than rewriting blocks in running ones.